**A Claude Code tool that deny rules and hooks can't stop**

A safeguard is effective only when the session it governs has no way to switch it off. For that reason, one Claude Code tool, which touches no files or data and does nothing but close the conversation, sits outside the usual controls. It raises no permission prompt and triggers no PreToolUse hook. As long as some other tool is still present, it survives deny rules, ask rules, `--disallowedTools`, and omission from a `--tools` list. That tool is `EndConversation`.